# Incident review: a proxy release that broke long conversations

**Summary.** An internal proxy forwards agent traffic to the Claude API for an assistant running on `claude-opus-5-5`. After a proxy release, resumed conversations began returning the preserved-thinking 400. That error comes from the prefix check, which tests whether the conversation before a replayed `thinking` block is unchanged.

**Cause.** The release tidied requests in two ways, and the history store saved the rewritten form:

1. It moved every `role: "system"` message into the top-level `system` field. That move invalidates every thinking block in the conversation.
2. It deleted `tools` on turns where tool use was switched off.

**Why teams could not find it.** Application code sent correct histories. A rewrite made by a library, proxy or gateway counts as an edit, and the callers behind it can neither see nor fix it.

**Proxy fixes.** System messages now stay where the caller put them. Tool use is disabled with `tool_choice: {"type": "none"}` while `tools` stays in the request. The proxy forwards `anthropic-beta` values and `thinking.block_binding` unchanged and returns `input_transformations` to the caller.

**Session recovery.** Sessions that failed on every request had the edit stored in their history. The first response was to resend the refused body, which was a mistake. The application now retries once with the `thinking-binding-controls-2026-08-01` beta header and `prefix_mismatch_behavior: "drop_block"`, then saves that choice on the session so every later request carries it, including after a restart. Stripping the invalid thinking by hand is the alternative remedy. Thinking produced after the repair stays valid as long as nothing before it changes again.

**Lesson recorded.** Repairing stored sessions did not close the incident. The edit itself had to be located, because new sessions would otherwise have hit it too.